Gareth is writing typed structures for a veterinary scheduling agent and must decide which parts of a function description, echoed inside a conversation summary, may be missing.

The object is the custom tool definition in a `tool_definition`, found in a `compaction` block's `tool_changes` under the compact-2026-09-04 beta of the Claude API's Messages API. It has `name` and `input_schema`, a JSON schema with `type: "object"` and optional `properties` and `required` that defines the shape of the `input` the model produces. The optional fields are `type` ("custom" or null), `description`, `allowed_callers`, `defer_loading`, `eager_input_streaming`, `input_examples` and `strict`. Values for `allowed_callers` are `direct`, `code_execution_20250825`, `code_execution_20260120` and `code_execution_20260521`.

```json
{
  "type": "custom",
  "name": "book_visit",
  "input_schema": {
    "type": "object",
    "properties": {"pet": {"type": "string"}},
    "required": ["pet"]
  },
  "allowed_callers": ["direct"]
}
```

Gareth marks only `name` and `input_schema` as always present, and his code returns the definition unchanged with the block.